When a skill in Anthropic's AI Governance plugin cites an AI-law effective date, threshold or obligation, it is meant to add three things: a warning that AI law is moving fast and the date or rule may have changed since training, a named place to verify it, and a pointer to `references/currency-watch.md` for the live list. The instruction comes from that same file, the AI Governance Currency Watch, which is part of `ai-governance-legal` in the GitHub repository anthropics/claude-for-legal.